Claude-fable-5-2 refused a logistics planner's route analysis so early that not one content block had finished. The developer holds a handoff token and wonders what the second model will do with an empty turn.

It starts again. With Resumable Messages (beta on the Claude API, header `resumption-2026-10-08`), a retry that carries the refusal's token in `resumption.token` leads to a takeover only when `messages` ends in all the turn's complete blocks. If `messages` has none of them, or no block completed, the other model begins the turn from the start, and server tools can run again.

On this path the client discards those blocks and sends `container` as the first request of the turn did. The other retry rules still hold: send within 5 minutes, choose a model that a fallback credit retry allows, and leave `fallbacks` out.